Hedges and filler words in investment banking materials can be deleted, and each also has an alternative fix: clarify in place of "basically", be precise in place of "pretty much", quantify in place of "really" or "very", and be specific in place of "kind of" or "sort of". None of them gets a replacement word. The rule belongs to the IB Terminology Reference, held by the ib-check-deck skill of the pitch-agent plugin in Anthropic's anthropics/financial-services repository.